Marcus's experts correct the same kinds of agent mistakes every week, and the corrections never improve the agent.

Cainex, which generates medical billing codes, closes that gap with a loop that CTO Uriah Israel described in Anthropic's "The Claude Code guide for startups" (August 20, 2026). An agent processes a batch. Auditors review the codes and the model's reasoning in an internal app and comment on both, with everything versioned and auditable.

Claude Code then reads the original predictions, corrections and comments from the database. Each correction is tagged by code type, such as diagnosis or procedure, which points to the governing guidance. Claude Code revises the part of the agent's instructions that produced the mistake, or writes new guidance for a genuinely new case. Every change is made against versioned instructions and tested against the failed records. The enforced rule is "fix the principle, not the example."